**Rewriting what an agent sends, or asking a person first**

Suppose an agent's file paths should be redirected elsewhere, or credentials should be injected into an input. Or suppose a person should approve a database write or an API call before it goes ahead. With the Claude Agent SDK, you handle both situations using hooks. These event-driven callback functions are able to transform inputs and outputs and to make sensitive actions depend on human approval.